**Q: Whenever my tutoring app moves a student to a new lesson, I rewrite the system prompt, and cache reads collapse. What should I do differently on Claude Opus 5.6?**

Stop editing the top-level `system` field. Prompt caching is a prefix match, so changing the system prompt invalidates the system cache and the messages cache behind it. Append the new instructions to `messages` instead:

```json
{"role": "system", "content": "The student has started lesson 4: fractions."}
```

The earlier prefix is untouched and stays cached. No beta header is required. Claude Opus 5.6 supports this on the Claude API, as do Claude Opus 4.8, 5 and 5.5, Claude Fable 5, 5.1 and 5.2, Claude Mythos 5, 5.1 and 5.2, Claude Sonnet 5.5 and 5.6, and Claude Haiku 5.5.